Each group that needs seats under the new consumption model has to be accounted for when a Claude Enterprise organization using SCIM moves off Standard and Premium seats. An admin checks this by opening Organization settings, then Organization and access, User provisioning and SCIM directory sync, and confirming that all such groups appear in the Enable group mapping table.